Billing for Claude usage in a Slack workspace goes to whichever Claude organization the workspace is connected to. The connection is made by an Owner of a Team or Enterprise organization, who takes the code from Claude's Slack reply to `claude.ai/admin-settings/claude-tag` and enters it under **Paste the pairing code**. Seeing **Connected to** with the workspace's name confirms acceptance. Clicking **Pair workspace** finishes this part of Claude Tag setup, and the page moves to the next step that applies.